**Q: Why would a company that builds AI models spend effort on other people's startups? How does Anthropic tie that to its mission?**

Anthropic's explanation rests on a belief about how AI reaches people. In its October 6, 2026 announcement expanding Claude Startups, its program for founders building companies on Claude, Anthropic said it created the program because it believes the benefits of AI will reach most people through the companies that build on top of models, rather than through the models alone. From that, Anthropic concludes that partnering closely with founders and developers is central to its mission. It expects AI to equip them to bring society faster scientific discoveries, entirely new categories of products, and more capable businesses.